**Q: Date filters for Slack search. What's the syntax?**

The slack-search skill in the partner-built Slack plugin (GitHub repository anthropics/knowledge-work-plugins) lists four date filters:

```
before:YYYY-MM-DD
after:YYYY-MM-DD
on:YYYY-MM-DD
during:month
```

Three of them take a full date in year-month-day form. The filter `before:` returns messages before that date, `after:` returns messages after it, and `on:` returns messages from that specific date. The fourth, `during:`, takes a month and returns messages sent during it, and the skill's example is `during:january`. A filled-in date looks like `after:2025-01-01`.